**What actually happens behind the scenes when I sign in to Claude Code with my Claude Console account?**

If you are the first member of your organization to do it, Anthropic automatically creates a workspace named **Claude Code** in the organization and adds you to it. If a colleague got there first, the workspace already exists and you are added the same way.

At sign-in, Claude Code also mints an API key in that workspace for you personally. Every member who signs in gets their own per-user key. Keys can't be created manually in the Claude Code workspace from the Console, so there is nothing for an admin to generate ahead of time.